"Review your changes before you commit" is a Claude Code prompt library entry for checking local edits:

```text
review my uncommitted changes and flag anything that looks risky before I commit
```

"Review infrastructure changes before applying" does a similar job for Terraform. Paste your plan output into the prompt first, then send:

```text
here is my Terraform plan output. what is this going to do, and is anything here going to cause problems?
```